**How agents get grouped in a workflow's progress display**

While a Claude Code dynamic workflow runs, its progress UI shows the subagents grouped by phase. Those groups come from the JavaScript script that Claude wrote for the run. The workflow's name and its list of phases are declared in `export const meta = {name, description, phases}`. To assign the next agents in the script to one of those phases, the script calls `phase("...")`.